**Two points where thinking can be found invalid around compaction**

After you edit a message or alter `system` or `tools` on a preserved-thinking model like claude-sonnet-5-6, trouble can surface at two moments in the Claude API compaction beta (`compact-2026-09-04`). One is the compaction request, since the thinking blocks it carries get compared with their originating conversation. The other is the first subsequent request that includes thinking from turns retained after the summary. Later requests still accept the compaction block itself. The comparison that the thinking fails is the prefix check.